"Explore data, manage collections, optimize queries, and generate reliable code with MongoDB best practices." This sentence is how one Claude marketplace listing sums up what its plugin is for. The plugin it describes is MongoDB (Self-Managed MCP), which uses the user's connection string and a self-managed MongoDB MCP Server to reach a MongoDB deployment.